analyze-payroll-cost is a skill included in the "[Retiring] Intuit QuickBooks" plugin in the Claude marketplace. It analyzes QuickBooks Payroll cost, payroll spend changes, top-paid employees and pay item drivers, and it covers practical payroll cost-control ideas. The analysis uses connected data such as payroll run, employee, payslip and paycheck data. The plugin's connector is retiring and stops working in January 2027.